An engineer at a podcast editing service wants to look back at last week's activity in his Anthropic organization and finds nothing recorded. He wonders whether flipping a switch today will fill in the missing week.

It won't. On Claude Models on Google Cloud (Anthropic managed), the Claude API that Anthropic runs behind a Google Cloud project, the Compliance API records no activity events while it is off. Events from that period can't be recovered afterward, so last week's gap stays.

To capture events from now on, he changes the setting for the Anthropic organization that account setup created:

1. Open the Claude Console.
2. Go to the Compliance page at `platform.claude.com/data-controls/compliance`.
3. Use the **Compliance API** toggle.

The setting needs to be on before the period that he will want a record of.